Kenji copied a working alert forwarder to turn it into a chat bridge. He wrote handlers for sending answers, and inbound messages still reach Claude, but Claude acts as though his server offers nothing to call.

The missing piece is a capability declaration. His server is a Claude Code channel, an MCP server that pushes events into a session (research preview; Team and Enterprise organizations must explicitly enable channels). A one-way channel omits `capabilities.tools`. A two-way channel declares both capabilities in the `Server` constructor from `@modelcontextprotocol/sdk`, as in this TypeScript:

```ts
capabilities: {
  experimental: { 'claude/channel': {} },
  tools: {},  // enables tool discovery
},
```

The `claude/channel` entry is required and registers the notification listener. The `tools` entry is the standard MCP tool capability and tells Claude Code that the server offers tools, such as his reply tool. Both values are always `{}`.